Hana maintains a real estate listing service. Some property photos arrive as files from agents' phones, while thousands of others already sit at web addresses. Her current workaround downloads every hosted photo, converts it to text and only then passes it to Claude, because she assumed that conversion was the single way in.

The Claude API offers two ways to include an image in a message: as base64-encoded data, or as a URL to the image. Hana can supply the URL for photos that are already hosted and drop the download-and-convert step for them. For files on her own disk, base64 remains the fit, and the encoded string goes in the `data` field of the image block:

```python
{
    "type": "image",
    "source": {
        "type": "base64",
        "media_type": "image/png",
        "data": image_bytes,
    }
}
```

Here `image_bytes` is the base64 string made from the file.